An agent may combine computer use with tools that the developer defined and streamed in fine-grained form through a beta header. After the move to Claude Haiku 5.5 and the `computer_toolset_20260801` toolset, that header, `fine-grained-tool-streaming-2025-05-14`, triggers a 400 error, since the Messages API refuses it in a request with a toolset entry. Deleting the header clears the conflict. To retain the streaming behavior, mark each user-defined tool that needs it with `eager_input_streaming: true`.